A customer of a bookkeeping app writes in: the assistant filed her coffee receipts under office equipment last Tuesday, and she wants to know what happened. The developer on support duty is about to write a throwaway script that dumps raw data for that run.

The app runs on Claude Managed Agents (beta), so there is already a place to look. The session viewer in the Claude Console shows what an agent did in a session. The developer can open the session that handled those receipts and see the agent's activity there without writing the script.

Tuesday's session is still available as long as nobody has deleted it, because Managed Agents keeps session history until the session is deleted. An archived session keeps its history too.